**A gateway token that keeps expiring**

Priya runs the internal gateway that her company's model traffic passes through. It accepts only tokens that expire quickly, so her developers paste a fresh one into their setup by hand several times a day.

Claude Code 2.1.341, released December 9, 2026, added a setting for this case: `customHeadersHelper`. It names a command, and that command adds HTTP headers to Claude Code's model requests. The setting was meant for gateways that need a short-lived token.

Priya can point `customHeadersHelper` at a command that supplies the header her gateway expects. Because the setting arrived in 2.1.341, her developers should first check which version they have installed:

```bash
claude --version
```